**Admin API changes in Anthropic Python SDK 1.10.0 and 1.11.0**

Versions 1.10.0 and 1.11.0 of the Anthropic Python SDK were both dated 2026-09-30. Version 1.10.0 made the Organization API endpoints generally available (GA). It added Claude Enterprise analytics, spend limits, and RBAC (role-based access control) groups and roles to the Admin API, plus per-user usage and cost reports, Plugins and Plugin Marketplaces. It also allowed removing a plugin's org-wide installation setting. Version 1.11.0 added a list spend limits endpoint.